**Attribution in retrieval-augmented generation on the Claude Platform**

Retrieval-augmented generation (RAG) means fetching relevant text and handing it to a model so that the answer rests on that text. Readers of such answers usually want to know where each claim came from. Several Claude Platform releases between July and September 2025 concerned this material and its sources.

Search result content blocks came first, on July 3, 2025. With them, a developer's tool could return search results carrying proper source attribution, and Claude cited those sources automatically. Anthropic described the citation quality as matching that of web search. Builders of custom knowledge bases no longer needed document workarounds to obtain citations. During the beta, requests enabled the feature with the header `search-results-2025-06-09`. The beta ended on the Claude API and Vertex AI on August 8, 2025, after which the header could be omitted.

September 3, 2025 brought support for citable documents in client-side tool results. A client-side tool result is what the developer's own application returns after handling a tool call, and from that date it could contain a document that Claude was able to cite.

A week later, on September 10, the web fetch tool launched in beta. It let Claude retrieve the full content of specified webpages and PDF documents.

Consider a museum's visitor assistant built that autumn. Its catalog lookup tool would return search result content blocks, its tool for loading a whole exhibition guide would return a citable document, and the beta web fetch tool would read a partner gallery's PDF brochure in full.